Every Monday, Lena, a recruiter at a regional bank, copies candidate names out of her company's hiring system and pastes them into a chat with Claude to get a status summary. She would like to stop copying. The `recruiting-pipeline` skill in Anthropic's HR plugin, found in anthropics/knowledge-work-plugins, has an instruction for this case. If an ATS (applicant tracking system) is connected, the skill tells Claude to pull candidate data automatically, update statuses and track pipeline metrics in real time. All three behaviors depend on that connection being in place. The plugin also works standalone, using the input that a person provides, which is how Lena has been working so far. Once her ATS is connected, the skill directs Claude to take candidate data from that system.